**Q: I'm on Pro and never picked a model in Claude Code. I assumed that meant Sonnet, with Opus reserved for pricier plans. What am I actually getting?**

Opus 5.6. Claude Code's `default` model is Opus 5.6 for Pro, Max, Ultra, Team, and Anthropic API accounts alike. Enterprise accounts depend on the organization: they get Opus 5.6 when the organization allows it, and Opus 5.5 or another allowed model when it doesn't.

One exception could affect you. On the Anthropic API, which here includes subscription plans like Pro, a new session that would default to Opus 5.6 can start on Opus 5.5 when you have fast mode turned on. Run `/status` in a session to check the current model, and `/model` to change it.